`tab_id` is an optional input on several browser tools in the Claude Messages API, among them `scroll`, `scroll_to` and `get_page_text`. On these tools it is typed as an optional string or null, and it names the tab to act on. If the field is omitted, the tool defaults to the active tab.

```
tab_id: optional string or null
```